**Which tools can report as running or send a further result**

Reporting that a tool call is still in progress, or sending another result for a call that already has one, works in the Claude Messages API only for a custom tool defined by the request itself. If the call belongs to any other tool, the API answers with a 400 `invalid_request_error` and never calls Claude. This async tools rule covers two kinds of `tool_result` block: one that follows an earlier result of the same call, and one that sets `status: "running"`.